Four questions shape a new Bundle credential in the Claude Tag API, a beta available only to Claude Enterprise organizations:

- What is it called? The required string `display_name` answers that.
- Which hosts get it? They go in the required string list `allowed_hosts`.
- Which paths get it? Every path does, unless the optional string list `path_prefixes` names some.
- What are the secret and its settings? The required `auth` object holds them for one credential type.

All fields must be accepted together, since nothing is stored when the API refuses even one.